The Compliance API's delete budget is a per-parent-organization limit added on top of the shared rate limit. It applies to two calls in the new projects experience: deleting a project and deleting one of its files.

```text
DELETE /v1/compliance/apps/projects/{project_id}
DELETE /v1/compliance/apps/chats/files/{claude_file_id}
```

When the budget is exhausted, the 429 has a `retry-after` header of `1`. Treat that as a minimum wait, and use exponential backoff if the 429 comes back.